Keeping Claude Code within an approved range of releases became possible through managed settings in version 2.1.163. A copy that is too old or too new for the allowed range will not start; the user is instead pointed toward a version that is approved. The two settings that define this range are named `requiredMinimumVersion`, for the oldest permitted release, and `requiredMaximumVersion`, for the newest.